**`forceLoginOrgUUID` and the keyless Console sign-in**

`forceLoginOrgUUID`, the Claude Code setting that names the Anthropic organization or organizations for login, has a side effect on the available sign-in options. Once the key is present in a settings file, Claude Code stops offering the keyless Console sign-in in the sessions that file applies to. This holds for any settings file, so a user, project, or local file triggers it just as managed settings do.